A freelance web developer named Kofi copies the same dev container configuration into five repositories. All five mount one volume, `claude-code-config`, at `~/.claude`, so Claude Code's settings and session history from every project end up in the same storage. He would like each project to have its own, without inventing a new volume name by hand each time.

The `${devcontainerId}` variable handles this. Including it in the volume's source name isolates Claude Code state per project. The reference configuration in the `anthropics/claude-code` repository uses `source=claude-code-config-${devcontainerId}` for exactly this purpose. With a `remoteUser` of `node`, Kofi's `devcontainer.json` entry becomes:

```json
"mounts": [
  "source=claude-code-config-${devcontainerId},target=/home/node/.claude,type=volume"
]
```

He keeps `CLAUDE_CONFIG_DIR` in `containerEnv` set to `/home/node/.claude`, so `.claude.json` is also written inside the volume.